A message thread's failure mode on the Claude API is quiet. A continue is a later call that sends only new messages onto the thread, and when one cannot go on, the entire conversation is sent again. That outcome takes longer than never having used a thread. An SDK helper may perform the resend, or drop the thread, without raising any error that application code would see.